On a courier startup's development machine, the route-costing helper first installs a mapping library and then asks an online service for distances. The developer plans to bundle that script with dispatch instructions so `claude-opus-5` can run it through the Claude API.

The bundle would be an Agent Skill: a folder with a `SKILL.md` file, plus scripts and reference files. Both steps in the script need to change first. Skills on the Claude API execute in the code execution tool's sandboxed container, which offers no network access and no runtime package installation, so neither the install nor the lookup can happen there.

The redesign keeps everything local. The startup ships a zone-to-zone distance table inside the Skill and rewrites the script so it needs no package installed at run time. Bundled files cost no context tokens until Claude reads them, and a script contributes only its output.